During testing, a developer at a brokerage watched her assistant submit an order through a Model Context Protocol (MCP) tool just as the network cut out. Nobody could say whether the order had gone through, and the team ended up phoning the operations desk to check by hand.

Her situation matches a question that the MCP Financial Services Interest Group (FSIG) uses to illustrate its topic of auditability and operational control: "If a connection drops after an order is submitted, what can the client establish about the outcome?" That topic covers what a financial institution needs to know about an MCP tool call to review an action or investigate an incident. The question is an example for discussion and is not a predefined deliverable. She can bring her case to the group through `#financial-services-ig` on the MCP Contributors Discord.